A developer reconciling costs for a travel itinerary service finds two odd kinds of retry after refusals. Some came back as API errors. Others succeeded but missed the caching discount. She writes a job that books a charge for the first kind and waits for a later adjustment on the second.

Both assumptions are wrong for fallback credit, the Claude Platform beta (header `fallback-credit-2026-07-01`) that bills a refused request's cached tokens at the fallback model's cache read price on retry. A retry that the API rejects isn't billed, so the errored attempts cost nothing. A retry that was served at the normal price is never credited later, so no adjustment will arrive for the second group.

Her job should record rejected retries at zero and treat full-price retries as final. To secure the discount on future requests, the credit token from the refusal has to apply on the retry itself.